**Q: We're about to deploy Claude Desktop on 3P with Amazon Bedrock. How do I decide how users should authenticate?**

A: Two questions settle most of it: do your end users already work with AWS, and do you need per-user identity in CloudTrail? Claude Desktop on 3P gives you five routes:

- A bearer token (`inferenceBedrockBearerToken`) suits a proof of concept or single team, but it is a shared key and not recommended for broad rollout.
- In-app AWS sign-in (`inferenceBedrockSso*`) suits broad rollout to users without AWS tooling.
- A named profile (`inferenceBedrockProfile`) suits developers who already use the AWS CLI.
- Identity provider sign-in (`inferenceIdpOidc`) applies when you run an authenticating proxy in front of Amazon Bedrock.
- The gateway provider replaces the Amazon Bedrock provider when you already operate an LLM gateway.

In-app sign-in and named profiles provide per-user CloudTrail identity.